Updating an internal FAQ, Arturo, a Claude Enterprise admin at a publishing house, drafts the line: "Our retention setting clears everything in Claude." Staff conversations now move between chatting and running code, and he wants to know whether the line holds.

It needs exceptions. In the unified Claude experience, which merges Chat and Cowork, the conversation stays on record: chat history, sharing, export, the Compliance API, and the data retention setting all work from it. Conversations, and the cloud sessions started in them, follow member deletion or the custom retention setting, which has a 30-day minimum.

Custom retention does not cover:

- standalone Cowork cloud sessions
- scheduled task runs
- Cowork history stored on a member's computer
- memory of members who have left the organization